A podcast research assistant runs a lead agent with a fact-finding helper. Mid-session, the developer adds a new archive site to the session's permitted hosts. The lead agent can open it on the following turn, but the helper still cannot.

Two rules of Claude Managed Agents (beta, header `managed-agents-2026-04-01`) explain this. First, when the `allowed_domains` or `blocked_domains` lists are updated on an idle multiagent session, every thread applies the new lists from its next turn. Second, the update leaves untouched the own lists of an agent in the `predefined_agents` list of `subagents`. Those remain as that agent's definition set them when the session was created.

The helper has its own `allowed_domains` without the archive, and a host must be covered by every applicable list. A newly blocked host, by contrast, would stop the helper from its next turn, because `blocked_domains` lists add together.